Token binding for fallback credit has a platform note. The token is the value that a Claude refusal can supply so that a retry on another model is billed at cache read prices, which differ by model. On Amazon Bedrock (bedrock-runtime included) and on Claude Models on Google Cloud (Google managed), it is bound to the caller identity, because there are no workspaces. The feature (header `fallback-credit-2026-07-01`) is in beta there, and also on the Claude API, Claude Platform on AWS, Claude Models on Google Cloud (Anthropic managed) and Microsoft Foundry.